**The three checks in a grading sign-off**

The grading sign-off is the point where the owner of a Claude-powered app approves how an eval scores outputs. After opening the pilot cases, a few examples that the grader has already scored, the owner is asked three things:

1. Would any of these cases have received a different score from you?
2. Does something that matters to you go unmeasured?
3. Is the grader penalizing something that you don't actually mind?

The questions are asked directly, about the graded examples themselves.